How far back should your records of Claude Platform on AWS activity go? The answer follows from their use, which is to help you investigate issues and see how your organization's usage behaves over time. A window of one or two weeks falls short of Anthropic's guidance. The recommendation is to log activity on a rolling basis of 30 days or more.